The trace viewer used by a car-wash subscription app cuts long URLs down to their last few dozen characters. A developer chasing a slow chat reply needs to know how that call reached Claude.

The tail of the URL is enough to tell the two Google Cloud offerings apart. A Claude API path at the end, such as `.../invoke/v1/messages`, marks Claude Models on Google Cloud (Anthropic managed). A `:rawPredict` or `:streamRawPredict` suffix marks Claude Models on Google Cloud (Google managed), which runs on Google Cloud's Agent Platform.

Expanding the trace confirms the reading. An Anthropic managed URL has the host `claude.googleapis.com` and includes the workspace ID. A Google managed URL has an Agent Platform host, for example `aiplatform.googleapis.com`, and its path contains `.../publishers/anthropic/models/{model}`.